If you run an MCP server that the Claude API calls, you can make the server's OpenTelemetry spans appear beneath the API's spans. The link is a W3C trace context value, which on a `tools/call` request points at the MCP client span. Read it from the incoming request: it is the `traceparent` that the API includes in `params._meta` on `tools/call` and similar requests.